A wholesale florist's owner tells Ibrahim, her part-time developer, that yesterday's reminder button "took forever and maybe failed". He needs to learn which button ran, with what inputs, how long it took and what came back.

The Claude Agent SDK email-agent demo keeps this as an `ActionLogEntry`, stored in `.logs/actions/` as an audit trail for Actions, its one-click chat operations. The TypeScript shape is:

```typescript
export interface ActionLogEntry {
  timestamp: string;
  instanceId: string;
  templateId: string;
  sessionId: string;
  params: Record<string, any>;
  result: ActionResult;
  duration: number; // milliseconds
  error?: string;
}
```

Ibrahim finds the run by `timestamp` and `sessionId`, then identifies the button through `templateId` and `instanceId`. The inputs are in `params`, and the handler's returned outcome is in `result`. `duration` is in milliseconds, so 9000 means nine seconds. The `error` string is optional and may be absent.